`crypto.createHash('sha256').update(verifier).digest('base64url')` is the Node.js expression that the Zoom plugin's PKCE guide uses to verify S256 hashing, the SHA256 method of deriving a code challenge in PKCE (Proof Key for Code Exchange). The test runs it on a fixed verifier and checks that the output equals a known expected challenge. The Zoom plugin is partner-built and sits in Anthropic's knowledge-work-plugins repository.

```javascript
const crypto = require('crypto');

const verifier = "dBjftJeZ4CVP-mB92K27uhbUJU1p1r_wW1gFWFOEjXk";
const expected_challenge = "E9Melhoa2OwvFrEMTJguCHaoeK1t8URWbuGJSstw-cM";

const computed_challenge = crypto
  .createHash('sha256')
  .update(verifier)
  .digest('base64url');

console.log(computed_challenge === expected_challenge); // Should be true
```